Anyone searching Claude's Settings for a switch that turns off only the monthly recap will not find one. The recap, a summary of your Claude usage on Free, Pro, Max and Ultra plans, comes by default on eligible accounts that have memory on, and it follows the memory setting. To disable it, go to **Settings > Your Claude** (**Settings > Memory** in the older layout) and turn off **Generate memory from chats**.